**Does each MCP tool get its own method name, so I'd send `"method": "searchFlights"`?**

No. In the Model Context Protocol (MCP), the method is `tools/call` for every tool, and the tool's name goes in `params`. The request is a JSON-RPC 2.0 message whose `params` hold `name`, `arguments`, and `_meta`. The `arguments` conform to the tool's `inputSchema`, the JSON Schema in its definition. Here's a complete request for version 2026-07-28:

```json
{
  "jsonrpc": "2.0",
  "id": 1,
  "method": "tools/call",
  "params": {
    "name": "searchFlights",
    "arguments": {
      "origin": "New York",
      "destination": "Barcelona",
      "date": "2027-06-15"
    },
    "_meta": {
      "io.modelcontextprotocol/protocolVersion": "2026-07-28",
      "io.modelcontextprotocol/clientInfo": {
        "name": "example-client",
        "version": "1.0.0"
      },
      "io.modelcontextprotocol/clientCapabilities": { "elicitation": {} }
    }
  }
}
```

Calling `sendEmail` or `createCalendarEvent` works identically, with that tool's own `name` and `arguments`.